A workspace administrator at a publishing house notices that editors now run plugins from inside claude.ai chat, and she wants that activity shown separately on her dashboard. Her colleague's copy of the same script, run for another organization, crashes on a missing key.

Both are using the Claude API's beta Get Plugin Usage endpoint, `GET /v1/organizations/analytics/plugins`, with `read:analytics` keys. The object she wants is `chat_cowork_unified_metrics`. It reports plugin use recorded while members had Chat and Cowork unified turned on, which is Cowork's features inside claude.ai chat.

```json
{ "chat_cowork_unified_metrics": { "distinct_session_plugin_used_count": 0 } }
```

The field is omitted from the response where Chat and Cowork unified is not available, so the script must check that it exists. In date-range mode (requests with `starting_date`), a count is null where it cannot be computed.